**Q: New to Claude Managed Agents. How do I stop a session from spending past about five dollars? Do I write a watchdog?**

A: Skip the watchdog and give the session a budget. The budget's amount is in cents, so "500" means $5. This is the way to enforce a limit, in preference to polling usage and sending `user.interrupt` yourself, because the platform's gate runs before each model request. It checks whether consumed list cost has reached the cap and pauses the thread if so.

The session then goes idle with `stop_reason: budget_reached` instead of terminating. No event you send resumes it. Update the budget to a value above the consumed list cost, or remove it with `"budget": null`, and the paused work resumes automatically.